**How to follow the `clean_gone` procedure**

Use this procedure when a repository holds local branches that were already deleted on the remote. These are the branches marked as [gone]. The steps are those of the `clean_gone` command, stored at `plugins/commit-commands/commands/clean_gone.md` in the commit-commands plugin of the GitHub repository anthropics/claude-plugins-official. The command's purpose is to clear out every [gone] branch together with its associated worktrees, and it directs Claude to carry out the three steps in this order.

1. **List the branches.** Run `git branch -v` and look for any with [gone] status.

2. **List the worktrees.** Run `git worktree list` and identify the ones that belong to [gone] branches, since those need to be removed.

3. **Run the cleanup loop.** A bash loop removes the worktrees and deletes the [gone] branches.

The loop in step 3 gets its input from a pipeline that reduces the branch listing to bare names:

```bash
git branch -v | grep '\[gone\]' | sed 's/^[+* ]//' | awk '{print $1}'
```

Each stage has one job:

- `git branch -v` produces the same listing as step 1.
- `grep '\[gone\]'` filters it down to the [gone] lines.
- `sed 's/^[+* ]//'` strips the '+', '*' or space at the start of a line.
- `awk '{print $1}'` prints the first field, the branch name.

The names are piped into a `while read branch` loop, one at a time. Removing the leading character lets a single loop handle both regular branches and branches with worktrees. For each name, the loop deals with any worktree and then runs `git branch -D "$branch"`.